While setting up an agent that grades students' programming exercises, a developer at an online school is tempted to open every network option up front in case something turns out to need it. Most exercises run on files alone, and he hasn't yet seen one that requires outside access.

With Claude Managed Agents (beta), he should start closed. In the Anthropic C# SDK, a limited-network environment uses `BetaLimitedNetworkParams`, and three settings are to be set only if the job needs them: `AllowedHosts`, `AllowPackageManagers` and `AllowMcpServers`. His first version sets none of them:

```csharp
using Anthropic.Models.Beta.Environments;

var environment = await client.Beta.Environments.Create(new()
{
    Name = "my-dev-env",
    Config = new BetaCloudConfigParams { Networking = new BetaLimitedNetworkParams() },
});
```

Should a later course require installing libraries, `AllowPackageManagers` is the setting to consider. The other two stay unset until a job calls for particular hosts or MCP servers.